Consent is the condition for a Coach to see a Client's Levels data in Claude, and only Clients who have consented can have their data read. Even with that consent, a Coach is never able to change a Client's data. These two rules govern Coach use of the Levels connector, the Claude marketplace listing that brings Levels glucose, meal and lab data into Claude.